**Do cache breakpoints pile up over a long thread?**

*If I mark one message block per turn, won't a 30-turn message thread blow through the breakpoint limit by turn five?*

It won't, because breakpoints on earlier stored messages aren't counted. For Claude API message threads (beta, `message-threads-2026-08-12`), a request with `thread` may carry at most 4 `cache_control` breakpoints. The count includes the top-level `cache_control` as one, breakpoints in the messages you're sending now, and those on the create request's `system` and `tools`, which count again on every continue request.

For example, one on `tools`, one on `system` and a top-level setting leave room for a single marker in the new messages. Going one over returns a 400 error with the code `thread_unsupported_request`.